**Fast, repeated Python checks**

A data scientist named Hana has an agent check her Python code many times a day. She does not want to wait long on each pass, and she wants the linter kept apart from her analysis packages.

Her Agent Skill can use `uvx` for these one-off commands in its `SKILL.md` instructions file. `uvx` runs Python packages in isolated environments, and its aggressive caching makes repeat runs near-instant. She writes:

```bash
uvx ruff@0.8.0 check .
uvx black@24.10.0 .
```

The part after `@` pins the version of each tool.

One condition applies: Python does not include `uvx`. It ships with uv, which is a separate install, so having Python on a machine is not enough. Hana notes that prerequisite in `SKILL.md` instead of assuming the agent's environment has it.